**Deciding whether to trust Claude with data analysis**

Consider a program director who spends hours each quarter comparing program attendance with employment outcomes. To learn whether AI can take this on, he can hand Claude data from an analysis he already finished, ask it to reproduce the work, check the results against his own, adjust his approach and try again. If the answers line up, he knows how to use AI and can trust it on similar tasks later, and if they cannot be made to match, he keeps the task himself. This cycle of testing against known results is the delegation diligence loop.